**Q: We use Enterprise Frontier Safeguards on Amazon Bedrock too. To keep the bucket count down, can Bedrock and our Claude Platform workspaces share one S3 bucket?**

No. The Amazon S3 bucket that you create for customer-owned storage on Claude Platform shouldn't also be used for Enterprise Frontier Safeguards on Amazon Bedrock. Customer-owned storage is the Enterprise Frontier Safeguards (EFS, in beta) feature that keeps a workspace's Sealed Safety Data in a bucket in your own cloud account.

Create a bucket for the Claude Platform setup, together with its KMS key and IAM roles, and keep the Bedrock setup out of it. With CloudFormation or Terraform, one setup file from the Claude Console creates the bucket, key and roles.